"The account exists, so why can't we start?" asked Tom, who manages a two-person engineering team at a furniture retailer. His engineer had set up a Claude Console organization the week before, and Tom had marked the setup task as finished on the project board.

Setting up the organization is only the first part. A Claude Console organization does not, just by existing, let a team start using the Claude API. The account also has to be funded with usage credits, the prepaid balance for API use. Tom's team should reopen the task and finish it in three steps: supply the additional information requested about the organization and its use case, enter payment details, and fund the account. With credits purchased, the team can use the Claude API in its commercial application.